When the Anthropic TypeScript SDK rejects a Messages request as too long, throwing an `AnthropicError` because `max_tokens` exceeds 21,333, the preferred remedy is to stream the response. There are two ways to do that, and the choice depends on what the code needs. An application that wants to process the events on its own passes `stream: true` in the request. An application that only wants the finished message calls the helper `client.messages.stream()` and then `finalMessage()` on the stream that it returns.